The 3-statement-model skill in Anthropic's anthropics/financial-services repository treats margin analysis and credit analysis as conditional work. Claude performs either one only if the user prompts for it or the template explicitly requires it, and skips it when no prompt is given. When they are performed, profitability margins are displayed on the Income Statement (IS) tab and credit or leverage metrics are displayed on the Balance Sheet (BS) tab.